**Is a customer-managed key a prerequisite for a workspace on EFS customer-owned storage? My setup checklist lists it as blocking.**

Your checklist overstates it. For a workspace that uses customer-owned storage, Anthropic strongly recommends a customer-managed key but doesn't require one.

Two keys are easy to mix up here. With Enterprise Frontier Safeguards (EFS), in beta, customer-owned storage keeps a workspace's Sealed Safety Data in a bucket in your cloud account, and on Amazon S3 you create that bucket together with its own KMS key. Anthropic checks that key when it tests your setup. The customer-managed key for the workspace is an addition beyond the bucket's key. Mark the item as strongly recommended, and look at what the customer-managed key adds before deciding to skip it.